Blog posts and news articles keep turning up when a materials engineer looks for background on a coating process, but his report needs references he can cite. He also wonders whether one collection could serve his colleague in the chemistry lab.

The Claude marketplace listing for SciSpace says to use the plugin when academic sources and citations are needed rather than web pages. According to that listing, SciSpace gives Claude access to more than 280 million scholarly papers. The collection has three kinds of document: peer-reviewed journal articles, conference papers and preprints.

The fields named are medicine, biology, chemistry, engineering, computer science, physics, social sciences and the humanities, so both the engineer's subject and the chemist's are included. After adding SciSpace to Claude, he asks for papers on the coating process and gets scholarly results.